A logistics company's Go assistant uses Claude Fable 5.2 through the Claude API, where declined requests are handed to a backup model within the same call. The team is now deploying to another platform and needs to know whether that setup carries over.

The handover is the beta server-side refusal fallback, set with the `Fallbacks` parameter on `client.Beta.Messages.New` plus the `anthropic.AnthropicBetaServerSideFallback2026_07_01` beta. It is documented for two places only: the Claude API and Claude Models on Google Cloud (Anthropic managed). A move between those two keeps `Fallbacks`.

Anywhere else, the Anthropic Go SDK's client-side refusal fallback middleware takes its place. It comes from `lib/betafallback` and is registered with `option.WithMiddleware(betafallback.BetaRefusalFallbackMiddleware(...))`. If the client has a `bedrock.With...` or `vertex.With...` option, the middleware goes to `anthropic.NewClient` ahead of that option.